**What `caller` records**

`caller` tells a Claude API client how a tool was invoked, and every `tool_use` block includes it. Traditional tool use produces:

```json
"caller": {"type": "direct"}
```

A call from Claude's code, made through programmatic tool calling (`code_execution_20260120` or later), produces:

```json
"caller": {"type": "code_execution_20260120", "tool_id": "srvtoolu_abc123"}
```

Here `tool_id` repeats the `id` of the `server_tool_use` block for the code execution run that made the call, which allows the two to be matched.